**Zoom Information Barrier scopes**

`information_barrier` is the prefix of the granular OAuth scopes for Zoom's Information Barrier policy endpoints, according to the scopes reference in the partner-built Zoom plugin in Anthropic's knowledge-work-plugins repository. `information_barrier:write:policy` is for creating a policy, `information_barrier:read:policy` for getting one by ID, and `information_barrier:read:list_policies` for listing policies. Updating uses `information_barrier:update:policy`, and removing uses `information_barrier:delete:policy`. Every one of the five is listed with an `:admin` and a `:master` suffix.